`usage` fields in Messages API responses report token counts, and on Claude Haiku 5.5 they come back higher than on Claude Haiku 4.5 for identical text. Token counting results rise in the same way. The reason is that Claude Haiku 5.5 counts the same text as more tokens. Two related effects follow: any fixed number of tokens holds less text than it did before, and a `max_tokens` value chosen for Claude Haiku 4.5 might cut off output of equivalent length.